**Q: I'm building a company Q&A agent in Claude Cowork and looking for a connector named "Confluence" on its own. Where is it?**

Add the Atlassian connector. In Claude Cowork, Confluence access comes through that connector, which covers both Jira and Confluence.

Once it's connected, an "Ask the Company" agent (an internal agent that answers engineers' questions from company systems) uses Confluence to search your wiki and runbooks for the documented answer first. When someone asks a how-to such as "how do I get a staging API key," Claude checks whether the wiki or a runbook already has the answer written down. You control the permissions and access that Claude has to the connected tool.